A writer drafts, an editor makes specific suggestions, and the next draft reflects them. Anthropic's "Building Effective AI Agents" guide uses that writer-editor collaboration to explain a workflow for AI systems. In the writer's place is a generator, which produces a first response and improves it over successive rounds of feedback. In the editor's place is an evaluator, which measures content against criteria set in advance and returns guidance that can be acted on. The guide calls this the evaluator-optimizer pattern.